Authentication libraries that you use with Sign in with Claude, a beta service, can drop safety checks when you customize them. If you swap the library's token request for one that you wrote, it might no longer run the Step 2 callback checks, which verify `state` and `iss`. It might also skip Step 4, the validation of the ID token returned by `auth.claude.com`, signature included. Where the library skips them, your own code has to check `state` and `iss` and validate the ID token.